Ending up with a complete `Message` after streaming from Claude in Java requires an object that has seen all the events. Create it before the stream opens, pass it each event through a `peek` step, consume the stream fully, and only then ask for the result. In the Claude Java SDK that object is a `MessageAccumulator`, fed by `accumulator::accumulate` and read with `accumulator.message()`.

```java
MessageAccumulator accumulator = MessageAccumulator.create();  // 1. create
try (StreamResponse<RawMessageStreamEvent> streamResponse = client.messages().createStreaming(params)) {
    streamResponse.stream()
        .peek(accumulator::accumulate)                         // 2. feed
        .forEach(event -> {});
}
Message message = accumulator.message();                       // 3. read
```